A computer science student got his class project running inside Zoom on Monday, served from his laptop through a temporary public address. On Tuesday, with no code changes, it no longer works.

The Zoom plugin's troubleshooting guide for the Zoom Apps SDK, in Anthropic's knowledge-work-plugins repository, lists this as "App works then stops" and gives the cause as a changed tunnel URL. A tunnel is the service that exposes his local app at a public address; the guide names ngrok and cloudflared as examples.

His Zoom Marketplace settings still point at the old address. The fix is to update every Marketplace URL that points at the tunnel domain, including the home page and the redirect URLs. Changing only one of them is not the fix the guide describes; it says every such URL.